**How to run a minimal transcription with Zoom AI Services Scribe**

These steps follow the Scribe Transcription Pipeline use case in the partner-built Zoom plugin for Claude, which lives in the GitHub repository anthropics/knowledge-work-plugins. Scribe is the Zoom service that the use case applies to turning existing files or storage objects into transcripts.

1. **Identify the input.** The flow begins with either an input file or a storage prefix.

2. **Generate a Build JWT.** This is the credential that the Scribe flow creates before it sends a request. The use case lists the wrong credential type, Build JWT versus a normal OAuth token, as a common failure point.

3. **Choose fast mode or batch mode.** Fast mode is for one short file when an immediate response is needed. Batch mode is for long recordings or for many files.

4. **Submit the Scribe request.** Each mode has its own endpoint. Fast mode uses:

   ```text
   POST /aiservices/scribe/transcribe
   ```

   Batch mode uses:

   ```text
   POST /aiservices/scribe/jobs
   ```

5. **Receive the result.** What comes back is transcript JSON or batch job state. A batch job is monitored in one of two ways, by polling or by webhook notifications.

6. **Persist the transcript output.** Saving the transcript is the final step of the minimal flow.